**We have a few Macs that several people take turns using, and Claude Desktop is on all of them. Should I just leave the automatic updates on and let it look after itself?**

For shared machines, turn them off. Disable Claude Desktop auto-updates via enterprise policies, then manage updates centrally through your mobile device management (MDM) solution, such as Jamf, Kandji or Microsoft Intune.

Without that policy, Claude Desktop for macOS updates automatically when new versions are released. Updating a copy in the system `/Applications` folder also requires the user to have administrator access and write permissions to `/Applications`, `Claude.app` and all contained files. Central management of installations and updates is available to administrators on Team or Enterprise plans.